Was the file read, written, or edited? The outer type of a file result from the code execution tool on the Claude API can't tell you, because all three commands share it. The nested type can: `text_editor_code_execution_str_replace_result` follows `str_replace`, `text_editor_code_execution_view_result` follows `view`, and `text_editor_code_execution_create_result` follows `create`. This Python loop prints it:

```python
for item in response.content:
    if item.type == "text_editor_code_execution_tool_result":
        print(item.content.type)
```

The shared wrapper being matched is `text_editor_code_execution_tool_result`.